A startup's lone in-house lawyer is reviewing a chatbot launch in the US and wants to know which state laws require telling people things about AI, and whether the FTC has a position.

The currency watch in Anthropic's claude-for-legal product-legal plugin, last verified 2026-05-10, names two US state AI disclosure laws: Nebraska LB 525, on chatbot disclosure to minors, and California AB 2013, on training data disclosure. It adds "and others", so those two are examples and not the full set. Separately, it lists FTC guidance on AI-generated content and deceptive claims and marks it as something whose current state should be verified. The lawyer reads the two named laws, searches for other state statutes, and checks the FTC's guidance as it now stands.